Samuel added a subsidiary to the **Allowed organizations** list in his Enterprise Admin Console, yet subsidiary accounts are still refused in Claude Desktop on company-managed laptops. On another group of machines, locked to one deployment mode, the block seems to do nothing at all.

Both symptoms come from managed profiles. On a device that has the `forceLoginOrgUUID` key, the key's value applies instead of the **Block other accounts after a member signs in** switch and the **Allowed organizations** list. Samuel adds the subsidiary's ID to the key, entered as a JSON array in one string:

```
["ID-1","ID-2"]
```

On a device whose managed profile restricts the deployment mode, the switch and the list don't apply, so he sets `forceLoginOrgUUID` in that profile to limit sign-in there.